An engineer has inherited an app that runs inside Zoom on an old library release, and he has been asked to bring it up to date without breaking anything. He wants a list of steps to work through. The Zoom plugin's zoom-apps-sdk migration guide, in the GitHub repository anthropics/knowledge-work-plugins, gives an eight-item checklist for upgrading the Zoom Apps SDK package `@zoom/appssdk`:

1. Update `@zoom/appssdk` in package.json.
2. Run `npm install`.
3. Check the changelog for breaking changes.
4. Test all capabilities in the Zoom client.
5. Verify that `getSupportedJsApis()`, the call that reports which APIs the client supports, includes the app's APIs.
6. Test in both meeting and main client contexts.
7. Test that the browser preview fallback still works.
8. Update the `version` parameter in `config()` if needed.

That last value is the SDK API version the app expects, not the NPM package version.